**Q: How do I stop scheduled tasks from running in Claude for Government? I assumed they were off until an admin opted in.**

They start out allowed. Claude for Government release 2026.10.14.1 added the **Scheduled tasks** setting under Config > Product availability, and it is on by default. To stop scheduled tasks, turn that setting off. Doing so stops scheduled tasks in both Cowork and Code on Claude Desktop 2.110.0 or later. Because the effect is tied to that version, check that members have updated the app when you turn the setting off.